`GET /v1/organizations/analytics/users` is the List User Activity endpoint of the Claude API. It reports activity metrics for each user in an organization, sorted by email address. Only organizations on a Claude Enterprise plan can use it, and the API key sent with the request must have the `read:analytics` scope. A basic call passes the key as a bearer token together with an `anthropic-version` header:

```bash
curl https://api.anthropic.com/v1/organizations/analytics/users \
    -H 'anthropic-version: 2026-10-21' \
    -H "Authorization: Bearer $ANTHROPIC_API_KEY"
```